**How CloudTrail classifies inference, file and similar calls on Claude Platform on AWS**

Running inference, processing batches, reading models, handling files or skills, managing user profiles, and querying usage and cost all fall into the same CloudTrail class on Claude Platform on AWS. Claude Managed Agents actions join them, except those for vaults and webhooks. CloudTrail sets this group apart from Management events, its label for control-plane operations. The class for these high-volume, data-plane operations, such as `CreateInference` and `GetFile`, is called Data events.